Tracing a Claude-generated file back to the message that produced it starts with the file's metadata in the Claude Compliance API. That metadata, for a file the assistant created through tool use, includes a `claude_chat_id` that may be null. Provided it is set, put the value into `/v1/compliance/apps/chats/{claude_chat_id}/messages`, fetch the messages, and look for the file's ID among them. The value to match on is:

```
generated_files[].id
```